**Q: My understanding is that in the Brand Voice plugin's guidelines, voice is the part that never changes and tone is the part that adjusts. Have I got that the right way round?**

You have. The guideline-generation skill in Tribe AI's Brand Voice plugin for Claude Cowork draws this line under the heading Voice Constants vs. Tone Flexes. Voice means personality, values and the "We Are / We Are Not" table of brand attributes and their counters, and it stays constant across all content. Tone means formality, energy and technical depth, and it flexes by context. A social media post and an enterprise proposal can therefore differ in formality and technical depth while expressing the same personality and values.